Lena designs websites for local shops. A bakery owner wants to know the cost, and Lena has three possible packages in mind. She is unsure whether to send one lump sum, an itemized list of her hours, or all three packages without comment.

The proposal-builder skill in Anthropic's Small Business plugin puts the price in a section called "Investment". The skill says to break the price into lines that the customer recognizes as decisions. For the baker, a line for online ordering would fit that description, since it is something she can choose to buy or skip.

Options are not required. If they are used, the skill says to present them as clearly labeled tiers, with the recommended one named. Should Lena offer all three packages, each gets a clear label, and the proposal states which one she recommends.